An orchestra's archivist runs a bash loop on Compute Engine that asks the Claude API for program notes on several hundred concerts. It swaps its Google identity token for Claude access once at the top and then runs for hours. The orchestra's Python web service, signing in the same way, needs no such care, and the archivist wonders what differs.

Both use Workload Identity Federation, in which a Google identity token (valid for roughly 1 hour) is exchanged at `POST /v1/oauth/token` for an access token. The Python service gives the Anthropic SDK a token provider through `identity_token_provider`. The SDK calls that provider again and repeats the exchange automatically before expiry.

A shell script has no such loop. If it runs longer than the `expires_in` seconds returned with the access token, it must refresh on a timer and repeat the exchange.